**What the new Python constructor implies when you adopt the Google-managed Claude offering**

A Python application on Claude Models on Google Cloud (Anthropic managed) creates its client like this:

```python
from anthropic import AnthropicGoogleCloud

client = AnthropicGoogleCloud()
```

On Claude Models on Google Cloud (Google managed), the same spot in the code reads:

```python
from anthropic import AnthropicVertex

project_id = "MY_PROJECT_ID"
region = "global"

client = AnthropicVertex(project_id=project_id, region=region)
```

Both new arguments connect to something outside the file.

**`project_id`.** Put your own project ID where `MY_PROJECT_ID` stands. That project, together with the identity that makes the calls, has to meet the offering's access requirements, and confirming this is the opening step of the migration.

**`region`.** The value `"global"` picks the global endpoint. The choice has a cost dimension, since prices depend on whether the endpoint is global, multi-region, or regional. Google Cloud sends the invoice and publishes the prices on its Generative AI pricing page.

After the client is swapped, the remaining steps are checks. Confirm that nothing your code relies on appears among the features this offering doesn't support. Send a test request to verify the setup, then run your own code against it. Before production traffic moves, read about rate limits. Google Cloud manages rate limits and quotas for this offering, so if the expected load needs more room, its "Quotas for Anthropic Claude models" page covers how to request a quota increase.